With IP allowlisting, a Claude Platform or Claude Enterprise organization names the IP ranges that it trusts, and Anthropic accepts covered requests (those to the endpoints and apps that the list applies to) only from those ranges. An attacker who obtains one of the organization's API keys then has a much harder time using it, which can prevent data leaks and lowers the odds of being billed for abusive traffic. The feature is in beta under your agreement with Anthropic, such as the Commercial Terms of Service and the Service Specific Terms. Expect that settings and behavior may change while the beta lasts.